Examples in a prompt reduce misinterpretation of instructions and lead to more accurate outputs from Claude. A reference answer in the Claude Cookbook's retrieval augmented generation (RAG) guide (July 2, 2024) named this as a key benefit of including them. In the recorded evaluation, the Claude 3.5 Sonnet judge accepted an answer written by Claude 3 Haiku that stated this benefit and also added points about consistency and complex tasks.